Picture a Java program that leaves its event loop at the first idle event of a Claude Managed Agents session. If that session went idle because it needs something from the client, the program stops listening while the session is still waiting for it. The idle event's stop reason tells the two cases apart: `requires_action` means the next move is the client's. With the Anthropic Java SDK (beta namespace), the fix is to negate `isRequiresAction()` before exiting.

```java
// Wrong: exits on every idle
if (event.isSessionStatusIdle()) break;

// Right
if (event.isSessionStatusIdle()
    && !event.asSessionStatusIdle().stopReason().isRequiresAction()) break;
```